# Choosing an activity type: additions, removals and restorations in the Compliance API feed

The `activity_types[]` query parameter of `GET /v1/compliance/activities` filters the Compliance API feed by type, and it cannot be combined with `exclude_activity_types[]`. Several types describe something being taken away or brought back, so the right filter depends on the object in question.

| Question | Activity type | Identifying fields |
|---|---|---|
| Did the list of values that a project tag key accepts change? | `claude_project_tag_key_values_updated` | `claude_project_tag_key_id` |
| Did the tags on one Claude project change? | `claude_project_tags_updated` | `claude_project_id` |
| Did Anthropic bring back a published artifact? | `claude_published_artifact_restored` | `claude_published_artifact_id` |
| Did a user delete a Claude Security finding? | `claude_security_finding_deleted` | `finding_id`, `scan_project_id` |

The first two rows are easy to confuse. A tag key (for example a cost code, with an ID like `tkey_01Ab...`) has a list of accepted values, and the values type counts edits to that list in `added_count`, `archived_count` and `unarchived_count`. The tags type concerns a single project. Its optional `set_claude_project_tag_key_ids` holds the keys whose value was set or changed, and its optional `removed_claude_project_tag_key_ids` holds the keys whose value was removed.

Pick the artifact type when an earlier `claude_published_artifact_deleted` record may no longer describe the current state. The restored activity means that Anthropic made available again an artifact that Anthropic had unpublished, and it reverses any deleted activity recorded for that artifact.

A deleted finding is different, because the user's deletion is permanent. That record carries the finding's ID (`find_...`), the ID of the scan project it belonged to (`spj_...`), and an optional `access_via`.

Whichever filter is used, keep paging until `has_more` is `false`, since a page can hold fewer than `limit` activities.